Two complaints arrive about the same test suite for a weather-station dashboard that uses the Claude API. One engineer says correct temperature answers are marked wrong. Another says buggy generated averaging functions are marked right.

Both can be true, because an eval grader, the function that scores an output, can fail in opposite directions.

The temperature cases use exact or substring matching, which tends to be too rigid. A reply of `4.0` fails against an expected `4`. The remedy is to normalise both the output and the expected answer before comparing, or to accept a small set of equivalent forms.

The function cases use tests, which can be too lenient when they are not thorough enough to catch wrong answers. To detect that, the engineer writes a plausible but deliberately wrong averaging function and confirms that it fails. If it passes, the tests need strengthening.